**The nine roles a listed member can have**

Code that branches on a member's role after calling `GET /v1/organizations/users`, the beta List Users endpoint of the Claude API, has nine possible strings to handle. They are `user`, `owner`, `primary_owner`, `membership_admin`, `managed`, `developer`, `billing`, `admin` and `claude_code_user`. Each returned user carries one of them in its `role` field, whose type is named `BetaOrganizationRole`.